**Decision guide: choices to settle before an nf-core run on real data**

Anthropic's nextflow-development skill, in the bio-research plugin of the knowledge-work-plugins repository, marks a decision point just before an nf-core pipeline is launched on real sequencing data. At that point it tells Claude to confirm two things with the user. One is which reference genome to use. The other is the option specific to the chosen pipeline: the aligner for rnaseq, the tools for sarek, or the read_length for atacseq.

**If the data is RNA-seq (pipeline `rnaseq`, for gene expression):** choose an aligner. The skill recommends star_salmon. When memory is low, hisat2 is the option it names.

**If the data is WGS or WES (pipeline `sarek`, for variant calling):** choose tools according to the kind of variant. Germline calling goes with haplotypecaller, and somatic calling goes with mutect2.

**If the data is ATAC-seq (pipeline `atacseq`, for chromatin accessibility):** choose a read_length. The four listed values are 50, 75, 100 and 150.

**If the run needs resource limits:** the skill shows three flags that cap CPUs, memory and time. They are added only if needed.

```bash
--max_cpus 8 --max_memory '32.GB' --max_time '24.h'
```

A user who wants rnaseq on a machine short of memory therefore has two relevant settings in the skill: the hisat2 aligner and the `--max_memory` limit.